To see which service account a Claude API federation rule points at, look for an ID that begins with `svac_`, such as `svac_01SDCCSbTxrXDpWc1phhtcfK`. The example response of the beta Get Federation Rule endpoint stores that value in `service_account_id`, next to a `service_account_name` and a `type` of `"service_account"`. A federation rule binds an external OIDC identity to Anthropic, and in the example these three fields make up the rule's `target` object.